Your own retry is the Claude API fallback approach for apps that need custom logic when a safety classifier refuses a request. The developer writes the code that detects the refusal and sends the request to another model. The developer also redeems fallback credit, which avoids paying for a second cache write. The other two approaches, server-side fallback and client-side fallback, are both in beta and handle the retry through the API or an SDK client setting.